**The brevity line's net effect on advisor cost**

The brevity line is a user-message request to the advisor model in the beta advisor tool (`advisor_20260301`, Claude API), such as `(Advisor: please keep your guidance under 80 words. I need a focused starting point, not a comprehensive plan.)` In Anthropic's testing it also led the executor model to consult more often, but total cost dropped since each consult was shorter. For the strongest cost-versus-quality tradeoff, combine it with the timing guidance in Anthropic's suggested system prompt for coding tasks, or with the alternative block for Claude Haiku 4.5 coding workloads if you swapped that in.